**Q: I keep seeing Claude Mythos 5.2 mentioned next to Claude Fable 5.2. What is it, and can anyone with an API account use it?**

Claude Mythos 5.2 is the counterpart to Claude Fable 5.2 and has the same capabilities, but access is restricted. It's available only to organizations verified through Anthropic's verification programs, one example being the [Cyber Verification Program](https://support.claude.com/en/articles/14604842).

If you run Claude Mythos 5 today, confirm that your organization has access to Claude Mythos 5.2 first, and change the model ID from `claude-mythos-5` to `claude-mythos-5-2` afterward. The Claude Fable 5.2 counterpart uses the ID `claude-fable-5-2`, and requests to the two models follow the same baseline rules.